On Monday a ski-resort operations assistant could still quote its lift-maintenance checklist; by Friday the file had vanished. The developer wants to know whether a removal leaves any trace. The assistant runs on Claude Managed Agents and keeps the checklist in a memory store, a persistent set of text files called memories.

Removals are recorded like other mutations, as immutable memory versions. Calling `memories.create` at a new path writes a version whose `operation` is `"created"`, and calling `memories.delete` writes one whose `operation` is `"deleted"`. The version history thus shows a memory's arrival and its departure. Filtering in Python isolates the removals:

```python
for v in client.beta.memory_stores.memory_versions.list(store.id, operation="deleted"):
    print(f"{v.id}: {v.operation}")
```

Passing `operation="created"` lists the additions instead. Memory stores are in public beta, and the SDK sets the `agent-memory-2026-07-22` header automatically.